Full text, structured sections or extracted citations: these are the three forms in which Claude can work with FDA filings, SEC filings, clinical papers, press releases and conference abstracts when doing evidence-based analysis in life sciences. The ability to search and read those documents comes from the Maven Bio connector, as described on its listing in the Claude marketplace.